**Output restrictions in transcription prompts**

An output restriction is a closing sentence in a prompt that limits what Claude should return. Three prompts in the Claude Cookbook recipe "How to transcribe documents with Claude" end with one: "Only output the code.", "Only output the text and nothing else." and "Only output the JSON and nothing else." In those examples, run on `claude-opus-5-5` with the Anthropic Python SDK, the replies consisted of the requested code, text or JSON alone, with no commentary around it.